**Q: New user here. Where do I see debug output for the Claude Code extension in VS Code, and how do I sign out when I'm done?**

Each task has its own command in the Claude Code VS Code extension. **Show Logs** displays the extension's debug logs, and **Logout** signs you out of your Anthropic account.

Neither command comes with a keyboard shortcut. The usual way to run the extension's commands is by name: open VS Code's Command Palette with `Cmd+Shift+P` on Mac or `Ctrl+Shift+P` on Windows and Linux, type "Claude Code", and look for Show Logs or Logout among the results.